**We want several teams, in different repos, to use the same release audit workflow. How do we distribute it?**

Include it in a Claude Code plugin. A dynamic workflow is a JavaScript script that orchestrates many subagents, and a plugin is the way to share one across teams or repositories. Place the script in a `workflows/` directory at the plugin root, or use the `workflows` manifest field to point at a different location.

The command name is namespaced by the plugin's name. If the plugin is called `acme-tools` and the script's `meta.name` is `release-audit`, people run it as:

```text
/acme-tools:release-audit
```